Logging in again is the remedy when the MCP Registry no longer accepts a publisher's token. Someone publishing a Model Context Protocol (MCP) server with GitHub-based authentication runs the command below, visits the GitHub device link it prints, enters the code shown in the terminal, and authorizes the application:

```bash
mcp-publisher login github
```

The error message that calls for this re-authentication is "Invalid or expired Registry JWT token". The MCP Registry is currently in preview, ahead of general availability.